**Inheriting a starter repo for a moderation bot**

A community manager for a multiplayer game gets a Go template from a teammate. In it, a Claude Managed Agents session can call the studio's own "ban player" function, and moderators approve or refuse each ban. Before shipping, she wonders whether the template's old dependency versions matter.

For this design they do. The template relies on the Go SDK's session tool runner (`client.Beta.Sessions.Events.NewToolRunner`), a helper that executes the custom tool calls an agent makes. An older runner can run a call that was denied, so a ban that a moderator refused might still go through. Use the runner only with the latest SDK release. The module is installed with:

```bash
go get github.com/anthropics/anthropic-sdk-go/v2
```

Moderators' decisions still come from her own event loop, because the runner does not send confirmations.